**Download, encode, and ask: a JPEG inside the request**

To put a picture's actual data into a Claude Messages API call, download the bytes, encode them, and decode the result to a UTF-8 string. The Python SDK request below sends that string to Claude Opus 5.6 in a `user` message along with a question:

```python
import anthropic
import base64
import httpx2

image_url = "https://platform.claude.com/docs/images/vision-example.jpg"
image_data = base64.standard_b64encode(httpx2.get(image_url).content).decode("utf-8")

message = anthropic.Anthropic().messages.create(
    model="claude-opus-5-6",
    max_tokens=1024,
    messages=[
        {
            "role": "user",
            "content": [
                {
                    "type": "image",
                    "source": {
                        "type": "base64",
                        "media_type": "image/jpeg",
                        "data": image_data,
                    },
                },
                {"type": "text", "text": "What is in the above image?"},
            ],
        }
    ],
)
```

The encoded string goes in `data`, and the source type that carries it is `base64`.